`speed` appears in a different place depending on the product, and removing it gives standard speed on Claude Opus 5.6. In the Messages API it is a request field (`Speed` in C# and Go); delete it, along with the `fast-mode-2026-02-01` beta header if the request sends that header. In Claude Managed Agents it sits inside the agent's `model` object (`Model` in C# and Go), and deleting it from that object is the step to take.